**Q: We send many parallel Claude API requests that share one long prompt. If I add caching, is it set-and-forget?**

Not entirely. Prompt caching in the Claude API is set with `cache_control` and brings pricing benefits, but it has conditions you need to design around. Caches have defined durations. Certain changes invalidate the cache, so you have to know which ones your code makes. The timing of concurrent requests also matters, which applies directly to a parallel workload like yours. Prompt caching supports pre-warming, though pre-warming rejects certain things, so check what it refuses before you build on it. The durations, invalidation rules, concurrency timing, pre-warming limits and implementation examples are at `https://platform.claude.com/docs/en/build-with-claude/prompt-caching.md`.